**Why a Claude Code subagent shows up as `"custom"` in telemetry**

Seeing `"custom"` where a subagent's name was expected means the agent is neither a built-in agent nor an agent from an official-marketplace plugin. Claude Code exports those two kinds of names exactly as written and substitutes `"custom"` for the rest. Setting `OTEL_LOG_TOOL_DETAILS=1` lifts the substitution so the real names are exported. The field affected is `agent_type` on the `claude_code.subagent_completed` OpenTelemetry event.